Each morning, an agent at a car-rental branch opens the desktop fleet program and clicks through screens to update mileage. It was built on Claude Opus 4.8. After the developer points it at Claude Opus 5.6, the request fails with a 400 error before the agent touches the screen.

The capability in play is computer use, and the likely cause is the tool version that the request declares. A Messages API request to `claude-opus-5-6` should declare the `computer_toolset_20260801` toolset. An earlier tool version can return a 400 error.

Swapping the declaration is only part of the job. For code coming from Claude Opus 5, 4.8, 4.7, 4.6, 4.5 or 4.1, or from Claude Sonnet 5, the toolset also changes the agent loop. The branch's loop code needs updating as part of the same migration.